**Who sees traffic under Enterprise Frontier Safeguards**

Enterprise Frontier Safeguards (EFS), a beta offering, is Zero Data Retention for eligible organizations that use Claude's most capable models. Understanding who looks at EFS traffic means separating three mechanisms: automated checks, human review, and the record of personnel access.

The first is automated safety monitoring, a set of Anthropic systems that look for patterns of misuse across many requests. It checks traffic in EFS workspaces as well, and no person sees the content during that step. An organization cannot supplement it with classifiers of its own, because EFS offers no way to add them. The checking is done by Anthropic's monitoring.

The second mechanism is Anthropic Human Review, and here the storage model matters. With EFS, Anthropic Human Review is always off, and people at the customer's organization review Safety Cases. A workspace on Anthropic-managed storage is not on EFS, since Anthropic keeps encrypted copies of its prompts and responses. When such a workspace has Anthropic Human Review turned on, a small, specialized team at Anthropic can review what the automated monitoring finds.

Access Transparency is the third. It records access to a customer's data by Anthropic personnel, for everything that the feature covers. Its scope has a boundary that EFS customers should know: on Claude Platform (the Claude API, set up in the Claude Console), Access Transparency has no record for data in customer-owned storage. Because EFS writes its Sealed Safety Data, meaning encrypted prompts, responses and model reasoning, to storage that the customer owns, that data falls on the unrecorded side of the boundary on Claude Platform.